Approving one project MCP server in Claude Code's approval dialog leaves a record on disk. Claude Code saves the approval in the local settings file, `.claude/settings.local.json`. For a single server from `.mcp.json`, the key written there is `enabledMcpjsonServers`, whereas choosing to approve all servers writes `enableAllProjectMcpServers` to that same file.